For qPCR data in the Allotrope Simple Model (ASM), a JSON-based standard for laboratory instrument data, the key fields are `target-DNA-description`, `melt-curve-datum`, `amplification-efficiency` and `cycle-threshold-result`, and their schema is `pcr/REC/2024/06/pcr.schema.json`. Plate data uses `plate-identifier` and `well-location` (A1-H12) along with `luminescence`, `fluorescence` and `absorbance`. According to the instrument-data-to-allotrope skill of Anthropic's bio-research plugin, those five fields come under the plate reader schema, `plate-reader/REC/2024/06/plate-reader.schema.json`.